**The intake step of the worker-classification skill**

Anthropic's claude-for-legal repository includes an employment-legal plugin, and its `/worker-classification` skill analyzes a proposed worker engagement before the work starts. Step 1 of the skill's workflow is information gathering. Claude is instructed to put every intake question to the user in a single block instead of asking them one at a time, and to say briefly why it is asking. The skill's stated reason is that attorneys answer better when they understand what a question is testing.

The intake has six parts: the work, control, economics, the arrangement, the purpose or purposes of the classification, and jurisdiction. Jurisdiction here means the place where the person will physically perform the work.

The questions about the work ask what the person will do day-to-day, whether it is a defined project with a clear end or ongoing indefinite work, and how specialized the skill is. They also ask whether the work is core to the company's business or peripheral to it. The skill illustrates the difference with two cases: a software engineer at a software company is core, while an IT contractor at a law firm is more peripheral.

Control is covered by four questions. Who sets the hours and schedule, the worker or the company? Where will the person work? Will the company direct how the work is done, meaning methods, process and sequence, or only what the end result should be? Will the worker supervise any of the company's employees?

After asking, Claude is to wait for responses before proceeding. Questions that the attorney cannot answer are noted as gaps, because they affect the analysis.